The approval page in Sign in with Claude (Claude Platform beta) shows users what an app is requesting. For the scopes `openid email`, it lists two items: **Confirm your identity** and **Share your email address**. The page does not ask the user for an organization when the request is limited to `openid`, `email` and `profile`.